**Retrospective: tunnel tokens that outlived a contractor's engagement**

*Context.* Our Claude Enterprise organization reaches a private Model Context Protocol (MCP) server from claude.ai through an MCP tunnel. Setup followed the normal division of labor. Dana, an Owner (a member with the Owner or Primary Owner role), created the tunnel and its tokens under **Organization settings > Tunnels** (`https://claude.ai/admin-settings/tunnels`). The infrastructure team, which included a contractor, used those tokens to run the tunnel stack in our network. Dana then added the connector under **Organization settings > Connectors**.

*Finding.* A month after the contractor left, both tokens that he had deployed were still good.

*Cause.* We assumed that a departure cancels a token. It doesn't: a token remains valid when the person who created or deployed it leaves.

*What each token does.* The connect token is what `tunnel-client` uses to open outbound connections to Anthropic. The setup token is what the `setup` component uses to add its certificate authority (CA) to the tunnel. These two, the CA and the proxy's server certificate are together called the tunnel credentials.

*Remediation.*
1. We replaced the connect token that the contractor had handled.
2. Dana revoked the setup token, which is an Owner's step.
3. After the revocation, we checked the tunnel's CAs.

*Follow-up.* These three steps are now part of our offboarding list for anyone who creates or deploys tunnel tokens. The review also showed that nobody was watching dates. Tunnel tokens and certificates both expire, so we now track the expiry date of each one.